**Q: What server does the Beauty Salon CRM by MakeBox plugin connect to?**

It connects to `mcp.makebox.ai`. Beauty Salon CRM by MakeBox, a Claude marketplace plugin for hair, nail, lash and barber salons, includes a connector named Makebox Ghl, and that address is what the connector points to. Makebox Ghl ships alongside the plugin's other components, such as `salon-bookings`, `salon-no-shows` and `account-and-setup`. The plugin itself is not a CRM: it works with one connected through MakeBox, which can be either MakeBox CRM or the salon's own GoHighLevel.